Anthropic Interviewer is a Claude-powered research survey tool on the Claude Free, Pro and Max plans, and the responses it collects serve more than one purpose. Besides showing Anthropic what its users want and need, they supply data for the analysis of AI's societal and economic impacts.